To handle a subagent's custom tool call promptly in a Claude Managed Agents multiagent session (beta), don't hold off until the session is idle. Any thread that is still `running` keeps the session out of the `idle` state, so `session.status_idle` may come much later than the call. The earlier signal is the event that the server cross-posts from the subagent's thread to the session-level stream: act on each call's outcome when `agent.custom_tool_use` arrives.